**Default write access in the Claude Code Bash sandbox**

Bash sandboxing in Claude Code has the operating system restrict where the shell commands Claude runs can write files. Before you change any sandbox settings, a sandboxed command can write in your working directories, in a temporary folder at `$TMPDIR`, and in some other folders. Locations beyond those are not writable by default, although the sandbox settings let you allow additional folders.